The eligibility list for zero data retention (ZDR) reaches a company on Claude Platform by one of two routes. The company can download each version with the API. If it can't use the API, its Anthropic account team can send the list as a file, and the company should ask for that version's ID along with it. The same limits apply on both routes: the list is confidential under the company's Agreement with Anthropic, it is for checking end customers' eligibility only, and only people in the organization who need it for that work may see it.